Whether the items to fetch are named in the request or merely implied by the job largely predicts how Claude Fable 5.1 schedules its tool calls on the Claude API. A user who lists several things to retrieve usually gets those calls in parallel. A bash-and-editor harness, a custom coding agent or a computer-use loop is different, because the task itself suggests the next independent steps. In such loops Claude Fable 5.1 might spread the calls out, making one each turn, and this is the exception to its usual parallel tool calls.